**Zoom handler isn't written yet. What should the tool entry say?**

*No zoom support in our executor so far. We also want the tool definition cached. One snippet, please.*

Both needs fit in one `computer_toolset_20260801` entry in the Claude API `tools` array:

```json
{
  "type": "computer_toolset_20260801",
  "configs": {
    "zoom": { "enabled": false }
  },
  "cache_control": { "type": "ephemeral" }
}
```

The `configs` part withholds `zoom`, the member tool that captures one screen region at full resolution. You have to turn it off explicitly, because every computer use member is enabled by default. Withholding it is better than leaving it on and returning errors. The `cache_control` part sits at the top level of the entry and sets a prompt caching breakpoint at the toolset definition.